Dispatchers at a courier cooperative report that a few questions to Claude about driver routes came back as errors. It happened just after an admin cancelled a credential that had been posted in a public forum, and they wonder whether an outsider saw their queries.

The cooperative reaches its route MCP servers through an MCP tunnel in Claude Enterprise, and the cancelled credential was a connect token. Revoking it blocks new connections, but open ones end only within about 5 minutes, or within 1 hour during an outage of Anthropic's token check. Until they end, whoever holds the token can still take requests meant for the cooperative's MCP servers, and those requests can fail. That is one possible cause of the errors.

The holder can't read the requests with only the token. If more could be exposed, such as stored keys or a host, the team checks whether to respond to a compromise.